After a routine dependency update to C# SDK 12.44.0, a construction-estimating app no longer compiles. The errors all point at one type name, `BetaSkill`, which the app uses when it tells a beta Messages request which Skill to load in the container. The developer wonders whether the capability was removed.

It was renamed. In the Claude SDK releases of August 27, 2026, the beta Messages type `BetaSkill`, which is the container Skill reference, became `BetaContainerSkill`. The fix is to replace the old name with the new one wherever the app refers to that reference.

| Before | From these releases |
| --- | --- |
| `BetaSkill` | `BetaContainerSkill` |

Teams on other languages meet the same rename in Python SDK 1.2.0, TypeScript SDK 0.122.0, Go SDK 1.68.0, Java SDK 2.59.0, and Ruby SDK 1.67.0.